Claude Mythos Preview has the narrowest platform coverage of any model listed for programmatic tool calling, the feature that lets a model invoke your tools from code in a code execution container. It is listed only for the Messages API on the Claude API. Claude Platform on AWS, Claude Models on Google Cloud (Anthropic managed), and Microsoft Foundry (hosted on Anthropic) offer the feature with other models, but none of the three lists Mythos Preview.